`isFile()` and `isGitHubRepository()` are the type checks on entries returned by `client.beta().sessions().resources().list(session.id())`, the beta method of the Anthropic Java SDK that lists a Managed Agents session's resources. Each entry in `.data()` is a discriminated union, a value that holds one of several variants. A passing check is followed by the matching accessor, `asFile()` or `asGitHubRepository()`, and either variant offers `id()` and `_type()`.

```java
var listed = client.beta().sessions().resources().list(session.id());
for (var entry : listed.data()) {
    if (entry.isFile()) {
        var fileResource = entry.asFile();
        System.out.println(fileResource.id() + " " + fileResource._type());
    } else if (entry.isGitHubRepository()) {
        var repoResource = entry.asGitHubRepository();
        System.out.println(repoResource.id() + " " + repoResource._type());
    }
}
```